Claude Opus 4.8, Claude Opus 5, Claude Opus 5.5, Claude Sonnet 5, Claude Sonnet 5.5, Claude Sonnet 5.6 and Claude Haiku 5.5 are the choices for a coding assistant that runs on Azure hosting and needs to swap its older messages for a summary on request. That makes three Opus versions, three Sonnet versions and a single Haiku version. Together they form the complete on-demand compaction list for Microsoft Foundry (hosted on Azure), where the feature is a Messages API beta requiring the `compact-2026-09-04` header.